**Numbers, please: how much of their work do developers actually give to AI?**

Research by Anthropic's Societal Impacts team, cited in Anthropic's 2026 Agentic Coding Trends Report, gives two figures. Developers used AI in roughly 60% of their work, yet they reported being able to "fully delegate" only 0-20% of tasks. The delegation figure is self-reported by the developers. The gap between the two numbers is the report's evidence that AI-assisted development is collaborative: AI is involved in most of the work, but only a small share of tasks gets handed over completely, without the developer staying involved.